A code reviewer looking at a static site builder notices that one Python process both calls Claude and spawns the shell where Claude's commands run. She asks whether those commands would receive the credentials that the parent process uses to reach the API.

With the Claude API's bash tool (`bash_20250124`), the application starts the shell, so it can drop those values at launch. The approach is to run `/usr/bin/env` with `-u <key>` for each of three variables, followed by `/bin/bash`. Unsetting `ANTHROPIC_API_KEY`, `ANTHROPIC_AUTH_TOKEN` and `ANTHROPIC_IDENTITY_TOKEN` this way means Claude's commands don't inherit the API key and tokens:

```python
import subprocess

keys = ["ANTHROPIC_API_KEY", "ANTHROPIC_AUTH_TOKEN", "ANTHROPIC_IDENTITY_TOKEN"]
unset = [arg for key in keys for arg in ("-u", key)]
process = subprocess.Popen(
    ["/usr/bin/env", *unset, "/bin/bash"],
    stdin=subprocess.PIPE,
    stdout=subprocess.PIPE,
    stderr=subprocess.STDOUT,
    start_new_session=True,
    text=True,
)
```